**`anthropic-version` and `anthropic-beta` on Claude Tag List Bundles**

`anthropic-version` and `anthropic-beta` are the two optional headers defined for List Bundles, the beta Claude API method that lists an organization's Claude Tag Bundles at `GET /v1/organizations/claude_tag/bundles`. The first is a string. The second is an array of `AnthropicBeta` values. Anthropic's example request for the method sets them like this:

```
anthropic-version: 2026-10-21
anthropic-beta: experimental-claude-tag-2026-10-21
```